A law professor supervises students who serve real clients while studying for the bar, and one of them wants to try a skill found in a public listing online. Three of Anthropic's practice-area plugins for Claude are relevant. Law Student provides Socratic drilling, case briefs, IRAC grading (issue, rule, application, conclusion), and bar preparation with jurisdiction-specific distinctions. Legal Clinic manages client intake, deadline tracking, case memos, and the supervisor review queue, which is where the professor's own work sits. Legal Builder Hub handles the student's request: it finds and installs community-built legal skills (reusable instructions for Claude) from public registries, and it runs a security review, license check, and freshness check on every install and update.